After a merger of two companies, an engineering manager finds her teams scattered across different tools. The original group hosts its code on one service, the acquired group uses another, and the planning staff track tickets in a third. Before she adds anything to Claude, she needs to know whether a single add-on can see all of them.

The GitKraken plugin for Claude works with five platforms:

- GitHub
- GitLab
- Azure DevOps
- Bitbucket
- Jira

If her teams use GitLab and Bitbucket for code and Jira for tickets, all three appear on that list. The plugin gives Claude access to commits, branches, pull requests and issues across every repository a user works in. Once it is installed, she can put questions to Claude such as "Show me pull requests in progress," a prompt taken from the plugin's marketplace listing.